**`zoom` and its companion `screenshot`**

`zoom` accepts a `region` written as `[x0, y0, x1, y1]` in viewport pixels and answers with a cropped, upscaled `image` of that rectangle, which helps Claude examine small text or controls:

```json
{ "region": [100, 200, 400, 320] }
```

`screenshot` needs no region: it captures the viewport and returns an `image` block. Each accepts an optional `tab_id` that defaults to the active tab. Both are members of the Claude API's browser use tool (`browser_toolset_20260801`), which your application executes. The API doesn't enforce input bounds, so check coordinates against your viewport.